Consider an app that turns recipes into JSON with fixed keys and calls Claude from an OpenAI SDK. It needs a schema that stays within the JSON Schema limitations of structured outputs, and any note explaining the schema must go in a `description` within `schema`, since the outer `response_format.json_schema.description` is disregarded. The setting that delivers this in Anthropic's OpenAI SDK compatibility layer is `response_format` with `json_schema` and `strict: true`. Substituting `text`, `json_object` or anything else yields a 400 error.